Hover, zoom and filter on a chart come from including the word "interactive" in the request, which leads Claude to build the chart with the plotly library. The default pairing is matplotlib and seaborn, regarded as the best fit for static charts of publication quality. This split between the Python libraries is defined in create-viz, the charting skill that belongs to the Data Analyst plugin in Anthropic's knowledge-work-plugins GitHub repository.